**Where skills and plugins came from after Claude Code 2.1.275**

Claude Code 2.1.275, released September 17, 2026, changed several of the routes by which skills and plugins reach a terminal session.

The first route is the claude.ai account. The release added syncing: skills and plugins enabled on a claude.ai account began to carry over to terminal sessions signed in with that same account. Each half had its own opt-out, `syncClaudeAiSkills: false` for skills and `syncClaudeAiPlugins: false` for plugins.

Synced skills live in a local account-skills folder, and editing a file there does not update the account. To make that visible, the release changed the results of the Write and Edit tools for files in that folder: they started to state that the change was not saved to the account and to explain how to save it. The description of the `ListPlugins` tool was also rewritten so that Claude knows what the tool covers, namely plugins enabled on the claude.ai account. Plugins installed locally with `/plugin` are outside its list.

The second route is a plugin marketplace. Version 2.1.275 added a form of the install command that names the marketplace directly:

```
/plugin install <plugin> --marketplace <source>
```

With this form, Claude Code offered to add the marketplace first and then installed the plugin.

The third route is npm. For a plugin whose source is an npm package, the release switched fetching to `npm pack --ignore-scripts` and added integrity verification. As a result, a package's install scripts stopped running when the plugin was installed.